**Advisor tool: server-side execution without server-side storage**

The advisor tool, in beta on Claude Platform, has Anthropic run the advisor model server-side while the executor model works on a task. Running there does not mean being kept there: the advisor model's output is returned in the API response, and nothing is stored server-side after the response. The tool is eligible for zero data retention for `/v1/messages` requests. Restrictions apply to Covered Models such as Claude Opus 5.6, which require 30-day data retention unless the organization qualifies to use them with zero data retention.